More thorough answers from Claude cost more usage, because a higher effort level applies more computation to each response. A Claude Enterprise organization that wants to bound this can set a maximum level per model. Administrators should expect the choices to vary, since each model has its own available levels and certain models have no effort setting whatsoever. The per-model maximum is called an effort limit, and it belongs to the model access settings in Organization settings > Models.